**Provider support for dynamic `/loop` intervals and the maintenance prompt**

In Claude Code's `/loop`, dynamically chosen intervals (Claude picks the delay when you omit the interval) and the built-in maintenance prompt (used when you omit the prompt) work on every provider, and also with feature-flag fetching turned off. A version condition applies in some setups. On Amazon Bedrock, Claude Platform on AWS, Google Cloud's Agent Platform, and Microsoft Foundry, or with fetching turned off, both features require Claude Code v2.1.248 or later.